Sometimes a team wants a Slack channel to remain in Claude Tag while Terraform, the tool that manages systems from configuration files, no longer controls its settings. Destroying the channel resource is the wrong move, because that removes the channel from Claude Tag. The correct edit swaps the `anthropic_beta_claude_tag_slack_channel` resource block for a `removed` block whose `lifecycle` sets `destroy = false`, followed by `terraform apply`. This applies to Anthropic's Terraform provider, whose Claude Tag resources call the beta Claude Tag API, open to Claude Enterprise organizations only.